A graduate student named Amara wrote a small Python script to show spending and time under her Claude Code prompt. It breaks whenever a value she expects is absent or empty.

Her script drives the Claude Code status line, a bar that sends JSON session data to a script on stdin and displays what it prints. The safe pattern parses stdin with `json.load(sys.stdin)` and guards each lookup twice: `.get(...)` with a default covers a missing key, and `or 0` covers a null value.

```python
#!/usr/bin/env python3
import json, sys

data = json.load(sys.stdin)
model = data['model']['display_name']
cost = data.get('cost', {}).get('total_cost_usd', 0) or 0
duration_ms = data.get('cost', {}).get('total_duration_ms', 0) or 0

duration_sec = duration_ms // 1000
mins, secs = duration_sec // 60, duration_sec % 60

print(f"[{model}] 💰 ${cost:.2f} | ⏱️ {mins}m {secs}s")
```

The format `${cost:.2f}` prints the estimated cost in dollars with two decimals.